An R&D engineer is sweeping wall thickness across a batch of enclosure designs and wonders whether one value that breaks a feature will end the whole run.

It will not. Under `adapt-prior-model.md` in Claude for Manufacturing, once the changed parameters are applied to the copied model, Claude is told to confirm that it regenerated with no failed feature. A failure is reported with the feature that failed and why. For her skill, `design-space-explore`, that row is marked `regeneration_failed` and the batch goes on.

Quoting handles it differently. In `rfq-to-quote` path B, which adapts a prior part's model, the line falls back to C2, meaning it is built from the drawing in a fresh new document.

The read-back follows: bodies, bounding box, volume and whatever else the caller records. Path B also checks each changed dimension against the drawing value it came from.